The message bus pattern introduces a shared communication layer where agents publish events and subscribe to them. Anthropic's post "Multi-agent coordination patterns" presents it as a response to growth: as agent count increases and interaction patterns become complex, direct coordination gets difficult to manage. Anthropic recommends it for event-driven pipelines in which the workflow emerges from events rather than a predetermined sequence, and in which the agent ecosystem is likely to grow.